**The exit condition for Reader Testing**

Reader Testing, Stage 3 of Anthropic's doc-coauthoring skill, checks a document with Reader Claude, a fresh Claude instance holding no context from the writing conversation. It can be run by sub-agents or manually by the user, and both approaches share one exit condition. The document is ready when Reader Claude consistently answers questions correctly and does not surface new gaps or ambiguities.